Halfway through handling a `tools/call`, Dmitri's inventory server needs the client's language model to decide which lookup to run. He is updating the server to Model Context Protocol version `2026-07-28` and cannot work out where his question travels or where the answer comes back.

The mechanism is MCP sampling, in which a server requests an LLM generation through the client. Dmitri's server answers the client's request with an `InputRequiredResult` and puts the tool-enabled `sampling/createMessage` request inside `InputRequiredResult.inputRequests`. The client then retries its request, here the `tools/call`, and the LLM's result arrives inside `inputResponses` on that retry. His handler reads the answer from there.

The client must have declared `sampling.tools` before he sends such a request. The same protocol version deprecates sampling: new implementations SHOULD NOT adopt it, and existing ones SHOULD migrate to LLM provider APIs directly.